Ravi works in finance operations and wants a dashboard tile showing which service the company's Claude Desktop apps have been told to use for inference. Today he emails IT every month to ask.

An analyst can fill the tile from the Compliance API. Whenever an administrator creates or replaces the organization's Claude Desktop deployment configuration, `GET /v1/compliance/activities` gains a `claude_desktop_deployment_configuration_updated` activity. Its `provider` field is the inference provider that the configuration selects after the update. A shortened record looks like this:

```json
{
  "type": "claude_desktop_deployment_configuration_updated",
  "provider": "vertex"
}
```

The field takes one of six values: `"bedrock"`, `"foundry"`, `"gateway"`, `"mantle"`, `"vertex"` or `"unspecified"`. The dashboard code should handle all six, `"unspecified"` included. The value describes the state after the update, not the provider that was selected before it.